A university research engineer, Tomasz, has a script called `server.js` that needs a key to run. He wants Claude to reach it from a GitHub workflow and is staring at an empty JSON file, unsure what shape it must take.

For the Claude Code Base Action, which runs Claude Code within GitHub Actions, the MCP config file is a JSON object with one top-level key, `mcpServers`. Under it, each server name maps to an object with three fields. `command` names the program, such as `"node"`. `args` lists its arguments, such as `["./server.js"]`. `env` holds environment variables, such as an API key.

```json
{
  "mcpServers": {
    "server-name": {
      "command": "node",
      "args": ["./server.js"],
      "env": {
        "API_KEY": "your-api-key"
      }
    }
  }
}
```

Tomasz saves the file, then points the action at it with `--mcp-config` and the file's path in `claude_args`.